**Q: If I ask Claude inside my Claude Code session to run `claude plugin eval init` for me, I figure I just get the blank template. Correct?**

Not in that situation. When Claude runs `claude plugin eval init` from inside a Claude Code session, the command prints the interview instructions for that session to follow and does not write a template. The interview is the authoring process in which Claude reads the plugin, asks what it should do well, proposes cases and graders, writes the case files, then runs the cases and reviews the grades with you.

Compare that with running the command yourself in a terminal, where it opens an interactive session for the interview. The command requires Claude Code v2.1.269 or later.